# Decision Guide: Which Email or Ad Metric Answers Your Question

The performance-report skill, from the marketing plugin in Anthropic's knowledge-work-plugins repository, pairs each metric with what it reveals. This guide starts from the question and points to the metric.

**Is the email list in good shape?** Look at delivery rate (emails delivered / emails sent) for list health and sender reputation, against a benchmark of 95-99%. Look at bounce rate (bounces / emails sent) for list quality and data hygiene, against a benchmark below 2%.

**Is the email audience holding and growing?** Unsubscribe rate, unsubscribes / emails delivered, is benchmarked under 0.5%. List growth rate, (new subscribers - unsubscribes) / total list, is benchmarked at 2-5% a month.

**Do emails produce results?** Conversions / emails delivered has a 1-5% range. Revenue per email is total revenue / emails sent, and its benchmark varies.

**Is the ad at fault, or the page behind it?** Paid click-through rate reflects the relevance of ad creative and targeting. Paid conversion rate reflects the landing page and the offer. For search ads, Quality Score, Google's relevance rating from 1 to 10, shows alignment among ad, keyword and landing page.

**Is the spend efficient?** Cost per mille (CPM) speaks to the cost efficiency of awareness, while cost per acquisition (CPA) speaks to cost efficiency across the full funnel.

**Are people tiring of the ad?** Frequency, the average number of times a user sees it, signals ad fatigue risk.

**Do ads matter when nobody clicks?** View-through conversions, from users who saw an ad without clicking, show the influence of display or awareness campaigns.